# Design note: credentials for a usage collector in a Claude Console organization

**Context.** Our team runs a service that pulls data from the beta Usage and Cost Analytics API, which reports historical token usage and cost by model, workspace, API key, or requesting identity. We are a Claude Console organization, so the data is similar to what the Console's Usage and Cost pages display. Console organizations authenticate with a Console Admin API key or another Admin API credential, for example an access token with the `org:admin` scope.

**Option A: a dedicated Admin API key.** The collector gets its own key. We store it in a secrets manager and rotate it regularly. Setting a key expiration when we create the Console Admin API key enforces that rotation.

**Option B: Workload Identity Federation.** A Console organization can define a Workload Identity Federation rule with the `org:admin` scope. The service then receives short-lived tokens, and no long-lived key exists that could leak.

**Decision.** We choose option B, because it leaves no long-lived key to store or rotate.

**Consequences for sending tokens.** Where an access token is passed to the SDK or the `ant` CLI through the environment, it goes in `ANTHROPIC_AUTH_TOKEN`. The variable `ANTHROPIC_API_KEY` must be unset there, since both tools use the key whenever the two are present. A direct HTTP call drops `x-api-key` and carries the token in `authorization: Bearer`.

**Identifying the integration.** The collector sets a User-Agent header, which helps Anthropic understand usage patterns. It follows this form:

```text
User-Agent: YourApp/1.0.0 (https://yourapp.com)
```